# Ticket to the cloud administrators: AWS setup for Claude Managed Agents on Amazon Bedrock

**Summary.** Our team wants to try the Claude Managed Agents beta on Amazon Bedrock and needs help with roles and services.

**Roles.** Please plan permissions for two purposes. One IAM role signs the requests that our code sends. Another is the role that each agent session runs as. The two need different permissions, so a policy written for one shouldn't simply be copied to the other. Claude Managed Agents has `bedrock:` IAM actions of its own.

**Services we expect to use.**

| AWS service | What it does for Claude Managed Agents |
| --- | --- |
| Amazon Bedrock AgentCore Runtime | Hosts the agent's built-in tools in our AWS account, with a dedicated container for each session |
| Amazon Bedrock AgentCore Gateway | Supplies the agent's MCP tools |
| Amazon EventBridge Scheduler | Can start sessions on a schedule, which suits our recurring report |

**Web search.** Our agent should be able to search the web with AWS's Web Search Tool, which is among the MCP tools delivered through AgentCore Gateway. Two controls govern access to gateway tools: the IAM role of the session and the authorization configured on the gateway itself. Please review both. AWS describes the tool on its "Add tools and skills" page.

**Reference.** AWS's guide to Claude Managed Agents (https://docs.aws.amazon.com/bedrock/latest/userguide/claude-managed-agents-bedrock.html) carries the integration details. It walks through account, role and sandbox setup and lists the permissions for both roles above. One of our tools won't use an SDK, and for that we will rely on the REST API reference that the same guide links to.